# Feasibility memo: three product proposals for an organization limited to billing customers

**Context.** Our app uses linked billing (beta, Claude API), where a customer's Claude organization pays for requests. Anthropic has limited our organization to billing customers, so we can't pay for requests ourselves. Any fix that consists of sending a request billed to us is closed to us.

**Proposal 1: bulk document tagging through Message Batches.** Not feasible. An organization with our limit can't use Message Batches, and creating a batch returns a `403 permission_error` with no error code. Batches couldn't be charged to customers even without the limit. A batched request that bills a customer comes back as an `errored` result with `invalid_request_error` and has to be sent billed to the app's organization. A customer's access token gets a `403 permission_error` on that endpoint, which has to be called as the app's operator service account.

**Proposal 2: customer-paid data analysis with billable code execution features.** Not feasible. A request that bills a customer and uses those features fails with a `400 invalid_request_error` and no error code. The remedy is to send it as the operator service account and billed to us, which our limit rules out.

**Proposal 3: run the product from a sister organization that Anthropic doesn't bill directly.** Not feasible. Anthropic can't bill customers on behalf of such an organization, and requests fail with a `403 permission_error` with no code. Customers have to be billed from an organization that pays Anthropic directly.

**Note for monitoring.** A `403 permission_error` with no code has appeared here for three reasons: batch creation under our limit, a customer's token on an endpoint that doesn't take it, and an organization that isn't billed directly.